Brian Impact Foundation, a nonprofit that awards grants and fellowships, operated with a lean team at the time of Anthropic's case study: just 13 people managed millions of dollars in grants. Project director Soomin Syd Kim described the limit this placed on reviewing candidates: "Even though you try your best to go through every candidate in a very equitable way, you run out of time and resources."